A junior analyst at a small wealth management office spends her mornings moving between Claude, where she drafts notes on listed companies, and several browser tabs, where she looks up the numbers. She wants the company financials available in the same place she writes.

One option is Fiscal.ai, a connector on the Claude marketplace. It is listed under the tagline "Clean Public Equity Fundamental Data". Public equity refers to shares of companies traded on public markets, and fundamental data means the figures that describe a company's business and finances. According to its listing, Fiscal.ai gives access to institutional-grade financial data directly within Claude, which matches her wish to stop switching between tools. To start, she opens the Fiscal.ai page on the Claude marketplace and selects "Add to Claude".